**`x-mcp-header` in MCP tool schemas**

`x-mcp-header` is an extension property in the Model Context Protocol (MCP), specification 2026-07-28, that lets a server designate specific tool parameters to be mirrored into HTTP headers on the Streamable HTTP transport. Network intermediaries such as load balancers, proxies and WAFs can then route and process requests by parameter value without parsing the request body. Those same intermediaries can see the header values, so server developers SHOULD NOT mark sensitive parameters (passwords, API keys, tokens, PII) with it.

```json
"region": {
  "type": "string",
  "x-mcp-header": "Region"
}
```